**Two-step pipeline: call one has Claude clean a dataset, call two should chart it. How do they share a sandbox?**

Carry the container ID from the first call into the second. Claude API responses from the code execution tool include a `container` object at the top level, beside the content blocks, and its `id` identifies the sandbox that was used. Store that value after the cleaning step and pass it back with the charting request so that both run in the same container.

Sharing is something you opt into. A request that omits an earlier response's container ID is given a new container, so the charting step would not find the cleaned file there. For unrelated jobs that default suits you, since each one starts fresh without any action on your part.